`claude.ai/analytics/claude-tag` is the Claude Tag section of the Analytics dashboard, where an organization follows spend trends for Claude Tag, the product that lets people work with Claude in Slack. The page refreshes once a day. For the period you pick, it reports total spend and projected month-end spend, spend by channel with a CSV export, DM versus channel spend, spend by kind of work, and any promotional credit. Billed figures on the page already reflect your organization's discount.